**Exact-match and parsing problems in tool call arguments**

A string comparison that worked with Claude Sonnet 4 deserves review on Claude Sonnet 5.6, where a value ending in a newline arrives with that newline preserved. Escaping is a wider concern, covering moves from Claude Haiku 4.5 and Claude Sonnet 4.5 as well as Claude Sonnet 4: the same argument may be escaped another way, which is why a standard JSON parser should do the reading. Both points are changes to tool input, the arguments of a tool call in the Messages API.